Lakshmi vaguely remembers deleting a notification about her online plant nursery's care-advice agent, and now she wonders whether she has lost her way into the report.

She hasn't. An administrator has two entry points for investigating an agent that risk detection flagged in Claude Managed Agents. One is the email, which contains **Review flagged agent**. The other is the **Risk detection** page, where she selects the risk. Without the email, Lakshmi uses the page.

Either route opens the agent's findings, which are grouped by session. She can therefore see which sessions of the care-advice agent are involved and work through them one at a time. Her next move is to expand a finding and read its three parts: **What Claude found**, **From the transcript** and **What to do**.